# Decision guide: which Claude in Chrome permission mode fits the task?

Claude in Chrome, available on paid plans, has three permission modes that govern what Claude may access and do. You pick one from the drop-down menu on the chat input, in the extension side panel or in Claude Desktop.

**Do you want to review each request yourself?** Choose Manually approve (Manual), which used to be named "Ask before acting." Claude pauses for approval before each action, and you answer with Allow or Deny. The details differ between the classic side panel and the Cowork side panel, the version that runs as a Claude Cowork session.

**Do you want speed with a safeguard?** Choose Automatically approve (Auto). Claude continues without asking about every step, reviews each action for safety, including checks for data exfiltration and prompt injection, and blocks what it judges unsafe. Prompts are fewer than in Manual, while the safety checks keep running in the background. The check was tested extensively before release, including by outside security experts who tried to get dangerous actions past it.

**Do you completely trust every action, connector, file, and app involved?** Only then is Skip all approvals (Skip), formerly "Act without asking," appropriate. Claude doesn't pause, apart from connector tools you have set to "Always ask," and nothing checks its actions automatically. The review before every action is the protection that Auto has and Skip lacks.

**Does the work carry real consequences?** Money, messages sent as you, and important files all qualify. No defense is perfect, and no mode replaces your judgment. If you are in Auto for such work, stay close and review what Claude does, or consider switching to Manual.